# Admin note: data exports in a Claude Team or Enterprise organization

This note for organization owners describes who can export which data on Claude's Team and Enterprise plans.

**Members.** A member's ability to export depends on one organization setting, "Allow members to export their own data", which an Owner or Primary Owner turns on. After that, members click "Export data" in Settings > Privacy. Members who can't see the button are advised to ask an owner whether the setting is on, so expect that question.

**Scope of a member's export.** The member receives their own chats and links to artifacts they own. The contents of files they uploaded are excluded, and there is no separate Claude Meetings (beta) folder yet. Because artifacts arrive as links, someone who later leaves the organization may find that they can't open them.

**Primary Owners.** This role has no "Export data" button in personal settings. A Primary Owner goes to Organization settings > Data and privacy instead, and the export there covers the entire organization's data.

**New members with a personal Claude account.** A person joining the organization doesn't need an export to bring their work along. Much of it can move straight into the organization's workspace, provided that the same email address is used for both the personal account and the organization. Tell new members that the move is partial, since not everything transfers.